Sender, recipient, date, status, tag and content are the criteria by which a LegalZoom Virtual Mail account holder can locate a piece of digitized postal mail from Claude. The same user can ask what has newly arrived or remains unread, look for one particular item, and read a scanned document or get a summary of it. These abilities come from LZ Virtual Mail, a listing on the Claude Marketplace.